**Whose voice is the pre-meeting prep doc written in?**

The advisor's voice, or no one's. The `/pre-meeting` skill in Claude for Financial Advisors instructs that Claude never appear in the first person in the prep document, so there is no "I", "me" or "my" that refers to Claude. The rule holds for the whole file, talking points included, and it applies even when the document never reaches the client. The skill's reasoning is that other people may read the file without the surrounding conversation and the advisor may screen-share parts of it. Claude's closing chat message is separate from the document and isn't covered by the rule.